To fetch from a shell the settings in force for a linked organization whose UUID is `91012d09-e48b-438e-a489-1bebfd8fa6f9`, one GET request with two headers is enough. One header carries your Compliance Access Key, here stored in an environment variable, and the other names the API version.

```bash
curl --fail-with-body -sS \
  "https://api.anthropic.com/v1/compliance/organizations/91012d09-e48b-438e-a489-1bebfd8fa6f9/settings" \
  -H "x-api-key: $ANTHROPIC_COMPLIANCE_ACCESS_KEY" \
  -H "anthropic-version: 2026-10-21"
```

This cURL command calls Get effective organization settings, an endpoint of Anthropic's Compliance API. The UUID in the path must belong to an organization linked under your parent organization.